An operations analyst at a hotel group creates her Slack app, enters both tokens and runs the bot's setup cell. It stops at once with a message that `ANALYST_ENV_ID` is not set.

She skipped a prerequisite. The Claude Cookbook's Python Slack data analyst bot (April 8, 2026) wraps a Claude Managed Agents agent that already exists, and that agent comes from the notebook `data_analyst_agent.ipynb`. Running that notebook saves three values to `.env`: `ANALYST_ENV_ID`, `ANALYST_AGENT_ID` and `ANALYST_AGENT_VERSION`. The bot checks all three during setup and raises a `RuntimeError` if any one is missing:

```python
for key in ("ANALYST_ENV_ID", "ANALYST_AGENT_ID", "ANALYST_AGENT_VERSION"):
    if not os.environ.get(key):
        raise RuntimeError(f"{key} not set. Run data_analyst_agent.ipynb first.")
```

The fix is to run the analyst notebook, then rerun the bot's setup so it reads the saved values.